The refusal-fallback middleware comes with the Anthropic SDK but is not active by default. Its job is to send a request again to a fallback model when Claude declines it with `stop_reason: "refusal"` on a call through `client.beta.messages` (Python spelling). Being included in the SDK doesn't turn it on: it runs only if you register it.